A warehouse-software vendor is adding a helper that answers pickers' questions on handheld scanners. The spreadsheet for picking a Claude model has a single column, price, and the lead engineer suspects that something is missing.

Two columns are missing. The Claude Platform guide "Choosing the right model" (platform.claude.com/docs/en/about-claude/models/choosing-a-model) evaluates the Claude model family on three criteria: capability, speed and cost. For the scanner helper, that means asking whether a model answers correctly, whether the reply arrives while the picker is still at the shelf, and what the day's volume costs.

Price alone misleads because the least expensive model can fall short on quality, while the most capable can be too expensive at scale. Anthropic recommends filling the cost column with cost per completed task rather than per token, and trying Claude Haiku 5.5 first for high-volume work with checkable outputs.